**Q: Can I make codebase exploration in Claude Code run on a cheaper model without changing my main model?**

Yes. Define a user or project subagent named `Explore`. It overrides the built-in Explore subagent and keeps its own `model` field, so setting `model: haiku` runs exploration on a lower-cost model:

```markdown
---
name: Explore
description: Searches and analyzes the codebase without making changes.
tools: Read, Grep, Glob
model: haiku
---

You search the codebase and report what you find.
```

Save the file in `~/.claude/agents/` for user scope or in the project's `.claude/agents/` directory for project scope. One exception applies: on a self-hosted runner with `--trust-workspace false`, Claude Code v2.1.349 and later ignore a project subagent that has a built-in name, so a project-level `Explore` has no effect there.